The `custom_connection` form appears when a user adds a Claude connector that collects OAuth credentials at connection time. It can contain these fields:

* **Server URL**, present if the listing uses a URL pattern (a regular expression that each customer's URL must match). Claude accepts only a matching URL.
* **OAuth client ID**
* **OAuth client secret**

The developer picks which of the two credential fields to ask for and marks each one as required or optional.